**`linked_organization_billing_unavailable` on a request with several steps**

When this error cuts a reply in Claude Platform OAuth linked billing (beta), the cost splits by what had finished. Any step that the Claude API request had already completed is paid for by the customer. Claude's turn before a web search is one such step. The reply that was cut is paid for by no one, neither the customer's organization nor yours.